# Decision guide: which key reads Connector Request Blocks?

List Connector Request Blocks is a Claude API endpoint in the beta Connectors API, open to Claude Enterprise organizations only. It reports which directory connectors the organization's members are stopped from asking for in claude.ai. The right credential depends on whose blocks you want to read.

**Reading the key's own organization.** Any accepted credential works:

- an Admin API key with the `read:connectors` scope,
- an Admin API key with the `read:org_audit` scope,
- a Compliance Access Key with the `read:compliance_org_data` scope, accepted only while the Compliance API is enabled.

**Reading a child organization of a parent.** You need a `read:org_audit` or `read:compliance_org_data` key that was created for all of the parent organization's linked organizations. Name the child in the optional `organization_id` query parameter, using its UUID or its `org_`-prefixed ID, and the endpoint reads that child in place of the organization the key was created in. Any other format gets a 400. An organization outside the key's parent gets a 404, as does one where the Connectors API is not available. In this call, `CHILD_ORG_ID` holds the child's ID:

```bash
curl "https://api.anthropic.com/v1/organizations/connector_request_blocks?organization_id=$CHILD_ORG_ID" \
    -H 'anthropic-version: 2026-10-21' \
    -H 'anthropic-beta: ce-connectors-2026-09-16' \
    -H "Authorization: Bearer $ANTHROPIC_API_KEY"
```

**Holding only a `read:connectors` key?** It cannot cross organizations. Like every key outside the parent-wide case, it may put only its own organization's ID in `organization_id`, and a different organization comes back as 404.

**Holding a key with no organization of its own?** Then `organization_id` stops being optional, and you must always pass it.